Before calling Claude Opus 5.6 on Claude Platform on AWS, an organization that has a Zero Data Retention (ZDR) arrangement has one thing to verify: whether the arrangement covers this model, since ZDR might not apply to every model. The call itself names the model as `claude-opus-5-6` and goes through the Python SDK's beta client, `AnthropicAWS`:

```python
from anthropic import AnthropicAWS

client = AnthropicAWS()
message = client.messages.create(
    model="claude-opus-5-6",
    max_tokens=1024,
    messages=[{"role": "user", "content": "Hello!"}],
)
print(message)
```